Sometimes a work item from Anthropic's queue has been claimed already, and your process only has to serve that single item. In a self-hosted Claude Managed Agents setup, this calls for no polling loop. The SDK's `EnvironmentWorker` covers the case with `.handle_item()`, also written `.handleItem()` or `.HandleItem()` across SDK languages. Should the item turn out to be a non-session work item, the method ignores it and force-stops it on its own.